A writing requirement under the statute of frauds may apply to certain contract types, but it operates as a defense and sits outside the plaintiff's prima facie case. Formation, by contrast, must in some jurisdictions be pleaded as separate sub-elements: offer, acceptance, consideration, mutual assent. Both caveats accompany a five-item baseline of contract existence, plaintiff's performance or excuse for nonperformance, defendant's breach, causation, and damages. That list, based on the Restatement (Second) of Contracts and CACI 303, is the breach of contract template in the claim-chart skill of Anthropic's claude-for-legal repository, and the jurisdiction's own law controls over it.